**Honestly, our tool descriptions are one-liners like "gets data". Does that text matter, or is it just for humans?**

It matters, because Claude uses it to choose. When the MCP connector (beta) exposes many Model Context Protocol (MCP) tools in a Messages API request, a supported model such as `claude-opus-5-6` picks among them by their names and descriptions. Clear, specific descriptions raise selection accuracy.

"Gets data" could describe nearly any tool on any of your servers. A line such as "Returns open bugs for a given project" tells Claude which user requests the tool fits. Rewrite the vague entries on the servers you control so that each states what its tool does.